When should the Send button unlock again? In a property-management tenant portal, the button currently re-enables as soon as Claude's first chunk of text finishes, and tenants sometimes submit a new question while the reply is still going.

A Claude Messages API stream has a fixed order of events that answers this. It opens with `message_start`, which contains a `Message` object whose `content` is empty. The content blocks follow, each ending in its own `content_block_stop` event. After the blocks come one or more `message_delta` events, which report top-level changes to the final `Message`. The stream closes with a final `message_stop` event.

The portal was treating the end of one block as the end of the response. It should lock the button at `message_start`, expect no content in that event, and unlock at `message_stop`.